**Q: Eleven speakers still haven't sent bios, and I dread writing nearly the same reminder eleven times. Can Claude chase them for me?**

Claude can take on the repetitive drafting, and you stay in charge of sending. After it has built your tracker, ask it to write a follow-up for each person that references that speaker's own session topic and the deadline:

```
For the 11 speakers missing bios, write friendly follow-up emails that
reference their specific session topic and deadline.
```

The same approach covers other groups, such as separate emails about scheduling rehearsal time with your tech team for sessions with complex A/V needs. Claude produces the similar drafts for all the recipients; you then review, personalize and send each one.